A developer building a recipe-suggestion app needs to name a Claude model in each request. She remembers roughly how the names look, so she pieces one together from the family name, a version number and a date-like suffix. The request comes back with an error.

The Claude API needs an exact model ID, the string that identifies a model. An ID that was guessed or constructed, and turns out to be incorrect, causes an API error. She should copy a real ID and use the model's alias wherever one is available. For Claude Opus 4.8 the alias is `claude-opus-4-8`. The Claude Models API, which describes the available models, supplies current IDs. In the Anthropic Python SDK, with `client` as the SDK client:

```python
for m in client.models.list():
    print(m.id, m.display_name)
```